**Keeping the sandbox while letting users enable Code Mode**

An administrator who requires the sandbox for Code sessions may still want users to try Code Mode, in which Claude writes scripts that call its tools (experimental). Claude Desktop on third-party (3P) supports this from version 19.39161.0, in up to two steps:

1. Claude Desktop's own configuration gets `codeModeWithSandboxEnabled` set to `true`.
2. Each Claude Code managed settings file or profile that also requires the sandbox, on the device or on an SSH host, gets `sandbox.allowCodeMode` set to `true`.

The sandbox doesn't cover the scripts. A misled Claude can run one with the user's full access, including to hosts missing from `allowedEgressHosts`.